`javascript_exec` is the action in the Claude API's beta browser toolset that executes JavaScript in the page context. Its input type is `BetaBrowserJavaScriptExecInput`. The result of the action is the value of the last expression in the code. The code should simply state the expression to be evaluated, and the reference warns: "do NOT use `return`". A valid input looks like this:

```json
{
  "text": "typeof window"
}
```